An architect at a travel booking company already operates a third-party proxy that handles all of the company's language model traffic. He would like to put Claude Code behind it, and he also wonders whether some requests could be sent to another vendor's model.

The first idea is workable. An organization with an existing LLM gateway or API gateway can use it with Claude Code in place of Claude apps gateway, the self-hosted gateway that Anthropic includes in the `claude` binary. He should know the limits, however: Anthropic does not endorse, maintain or audit other gateway products.

The second idea is unsupported. Anthropic doesn't support routing Claude Code to non-Claude models through any gateway, whichever product it is. His proxy should forward Claude Code's requests to Claude models only.